**Two delays to expect around a run's end**

A missing evaluation or a missing agent turn near a dynamic workflow run in Claude Managed Agents (beta) can each be normal behavior. Evaluation holds off for as long as a run is running, and the turn the agent takes on the run's ending notice can then trigger it; this applies to sessions with an outcome defined. The agent's turn is itself postponed when the run finishes during a pause at the spending limit, until the client raises or removes the session's budget.